**Q: Our note-taking bot joins Zoom calls with an On-Behalf-Of token. I figured that once it's in, it stays to the end even if the person who authorized it drops off early. That's how it works, right?**

No. Per the bot-authentication reference in the partner-built Zoom plugin for Claude, an OBF (On-Behalf-Of) token requires the authorizing user to be in the meeting, and the Meeting SDK bot is immediately disconnected if that user leaves.

The behavior you describe belongs to the ZAK (Zoom Access Key) token. A ZAK token has no user-presence requirement, and a bot that joined with one stays connected if the token's owner leaves the meeting.